**Routing tasks to the right subagent within 15,000 tokens in Claude Code**

Getting Claude to pick the intended subagent in Claude Code depends on text that distinguishes that subagent from the others, and that text has a shared size limit of 15,000 tokens across your custom subagents. Both requirements concern the `description` field, which Claude reads when choosing whether to delegate. Aim for descriptions that are specific yet short. If the total grows too large, trim them and move detail into each subagent's system prompt, which loads only when that subagent runs.